`onEngagementContextChange` and `onEngagementStatusChange` are the two named events that a Contact Center app running in the Zoom Client subscribes to, according to the Contact Center web reference in the Zoom plugin for Claude. The same reference adds variable change events as a third kind of subscription and marks them as optional. Subscribing is step four of the app's five-step lifecycle and follows the initial read of engagement context and status.